**What counts as evidence in the copilot-kit-ag-ui demo**

The copilot-kit-ag-ui demo lives under `managed-agents/` in Anthropic's claude-quickstarts repository. It is a chat app in which a Claude Managed Agent acts as a personal finance assistant and CopilotKit renders the conversation. The demo includes a Claude Code skill named `verify`, whose stated purpose is to build and drive the demo so that changes are verified end-to-end. The skill tells Claude to build and drive the real server, and it says of type checking: "`npm run typecheck` is CI's job, not evidence."

Evidence comes at two levels. The first needs no Anthropic credentials and no provisioned agents. Given stub IDs, the server boots and serves everything except a live agent turn:

```sh
npm install && npm run build
ANTHROPIC_API_KEY=sk-ant-test ANTHROPIC_ENVIRONMENT_ID=env_x \
  ANTHROPIC_AGENT_ID=agent_x ANTHROPIC_AGENT_VERSION=1 PORT=8799 npm start
```

At this level an error can be the expected result. With the placeholder key in place, a POST to `/api/copilotkit/agent/financial-assistant/run` reaches the AG-UI adapter and then fails with a 401 from Anthropic. The skill treats that 401, seen in the `RUN_ERROR` event of the SSE (server-sent events) response, as proof that the full path from the route to the SDK works.

The second level uses real credentials and covers the live turn that stub IDs cannot. Claude runs `ant apply agents environments` once, starts `npm run dev`, and opens http://localhost:5173. It then sends a prompt that triggers a visual tool, such as "show me a growth projection for $500/month at 7%", and confirms that the chart renders inline.